# The anatomy of a Claude Code plugin

Plugins in the GitHub repository anthropics/claude-plugins-official follow a standard structure. A plugin is a folder, and its metadata lives in `.claude-plugin/plugin.json`, which the structure marks as required. Four further parts are optional. A `.mcp.json` file carries MCP server configuration, `commands/` holds slash commands, `agents/` holds agent definitions, and `skills/` holds skill definitions. A `README.md` supplies the documentation.

A reference implementation is available at `/plugins/example-plugin`. It sits in the `/plugins` folder, which contains the internal plugins that Anthropic team members develop and maintain.

One case is handled differently. A plugin's repository may ship skills, meaning `SKILL.md` files, without any `.claude-plugin/plugin.json` manifest. The plugin's marketplace entry can then declare the skills itself by turning strict mode off and listing them explicitly:

```json
"strict": false,
"skills": [
  "./skill-a",
  "./skill-b",
  "./skill-c"
]
```

A plugin declared this way is called a skill-bundle plugin.

The standard structure shows that a plugin may bring MCP server configuration and several kinds of files with it, and the repository's README attaches a warning to plugins in general. Users should make sure they trust a plugin before they install, update or use it. Anthropic states that it does not control what MCP servers, files or other software are included in plugins. It also states that it cannot verify that they will work as intended or that they won't change. For more information on a given plugin, the README points to that plugin's homepage.